**Letting Claude work with GitLab issues, merge requests and pipelines**

A team that wants Claude to look up a pipeline's status, search a project's code, update an issue or leave a comment on a merge request needs a way for Claude to call the GitLab REST API. In Claude Tag, that route is the GitLab connector. One access token is all it stores, and all four kinds of work (reading and searching projects, managing issues, commenting on merge requests, checking pipelines) happen as API calls made with that token.